An advisor who wants a review prep document from the Claude for Financial Advisors plugin can ask in ordinary words or with a slash command. Saying "client meeting tomorrow", "quarterly review prep", "prep for [client]" or "get me ready for my meeting with [client]" matches a listed trigger, as does writing "pre meeting" or typing "/pre-meeting". Each of these six phrases is a trigger for the plugin's `pre-meeting` skill, published by Anthropic.